eval-audit-and-sweep, the example skill from Anthropic's "Picking the Right Model" workshop, is not tied to one evaluation tool. Its description says it is applicable to any eval framework because its guidance is framework-agnostic. The examples it names are custom harnesses, tau-bench, inspect-ai and pytest-based evals, and the list ends with "etc.", so those four are illustrations rather than the full set.